Trap 6 of the QuickBooks report traps file in Anthropic's Small Business plugin treats a negative figure anywhere in an accounts payable aging summary as proof that vendor credits were netted into the buckets. The skill should then say that the vendor holds a credit rather than report negative overdue money. The file calls this the payables twin of a rule in the `ap-processor` skill, "a vendor total is a net figure," which applies the same reading to any aging source.